Adapting the Claude Code Migration Kit's Step 3 prompt to a specific migration takes a few substitutions. Two model choices, already settled in the Model plan approved at the feasibility gate, go into `[implementer model]` and `[reviewer model]`. The team's searchable TODO/PERF/BUG markers from rulebook §3 replace `[TODO(port)]`, and the chosen batch size replaces `[100]`. Where the queue produces modules or units instead of files, the word "file" changes to match. These are the placeholders of the translation kickoff prompt, `prompts/04-translation-kickoff.md`.